Priya has just taken over IT operations at a mid-sized architecture firm. Her first job is to write one internal tool that handles everyone who belongs to the firm's Anthropic organization: seeing who is there, checking one person, changing what role they hold and taking them off when they leave.

The Users endpoints of Anthropic's organization API cover those four needs with four operations, all under the path `/v1/organizations/users`:

```
GET    /v1/organizations/users            List Users
GET    /v1/organizations/users/{user_id}  Get User
POST   /v1/organizations/users/{user_id}  Update User
DELETE /v1/organizations/users/{user_id}  Remove User
```

List Users lists the organization's members. Get User retrieves one member by user ID, Update User updates a member's organization role, and Remove User removes a member from the organization. Three of the four share a path that ends in the member's user ID, so her tool chooses among them by HTTP method.